**Can I drop `flush=True` from my streaming print call?**

It looks like clutter. The Claude API is already streaming tokens to my Python script, so surely a bare `print` is enough?

**Answer:** Keep it. When you print streamed text, always flush the output so that tokens show immediately. Receiving tokens from the Claude API and displaying them are separate steps, and `flush=True` takes care of the second one. The standard form is `print(text, end="", flush=True)`:

```python
with client.messages.stream(
    model="claude-opus-5-6",
    max_tokens=64000,
    messages=[{"role": "user", "content": "Write a limerick"}]
) as stream:
    for text in stream.text_stream:
        print(text, end="", flush=True)
```

The same argument belongs on any print call that shows streamed fragments, including the text deltas you get when iterating over events.